**The `target` object in a federation rule response**

`target` names what a federation rule mints an OAuth access token for, and it is currently always a `service_account` target. In the example 200 response of the Claude API's Update Federation Rule endpoint it has three fields, `service_account_id`, `type` and `service_account_name`, and the service account ID starts with `svac_`. Setting `target` in an update replaces the entire object.

```json
"target": {
  "service_account_id": "svac_01SDCCSbTxrXDpWc1phhtcfK",
  "type": "service_account",
  "service_account_name": "service_account_name"
}
```